Amara's video-captioning service keeps everything in cloud buckets, and she wants agent conversations there too. Her first sketch downloads one large file, adds the new lines, and uploads the whole thing again on every write.

The Claude Agent SDK has a reference `SessionStore` adapter for object stores that uses a different layout. A `SessionStore` mirrors session transcripts to an external backend through `append()`, which writes entries, and `load()`, which reads them back for resume. The object-store adapter writes one part file per `append()` call. When `load()` runs, it lists the parts, sorts them, and concatenates them.

S3 is the example backend. The TypeScript version is in `examples/session-stores/s3` in the `anthropics/claude-agent-sdk-typescript` repository, and the Python version is `s3_session_store.py` under `examples/session_stores/` in `anthropics/claude-agent-sdk-python`. It isn't a published package, so Amara copies it into her project, installs her storage client, and adapts it.